**`formation_date` and anniversary-based deadlines**

`formation_date` is a field on each entity in `compliance-tracker.yaml`, the tracker kept by the entity-compliance skill in Anthropic's claude-for-legal corporate-legal plugin. The skill uses it as the starting point for calculating anniversary-based filing deadlines. The field may be null, and when it is, the skill sets the status to `unknown` and flags the entry for confirmation.

```yaml
    formation_date: "[date or null]"
```